**Dark mode in an MCP App without `[data-theme]` selectors**

An MCP App that takes its colors from Claude's `--color-*` host variables doesn't have to write separate `[data-theme]` rules for light and dark mode. A single declaration serves both:

```css
body {
  color: var(--color-text-primary, light-dark(#141413, #faf9f5));
}
```

The reason is that Claude defines its token values with CSS `light-dark()`, which resolves according to the root `color-scheme`. The condition is that this root `color-scheme` has been set. The TypeScript helper that sets it is `applyDocumentTheme(theme)`, exported by `@modelcontextprotocol/ext-apps`.